Validate Plugin Marketplace Archive does not refuse an upload just because it cannot be read as a plugin marketplace. This Claude Plugins API endpoint, which checks whether a `.zip` would synchronize into claude.ai, reports the problem instead. The response is an ordinary validation report in which `valid` is `false`. The Plugins API is open to Claude Enterprise organizations only, excluding those with HIPAA readiness enabled.